**Q: I sent just one new plugin ID to a Claude Tag Bundle's plugins update, thinking it would be appended. Now the other plugins are gone. What happened?**

The update doesn't append. In the Claude Tag API (beta, Claude Enterprise only), updating the plugins of a Bundle, the object that gives Claude tools in Slack, overwrites the entire list with whatever you send in `plugin_ids`. Any plugin missing from the request is removed. That includes a plugin that someone added in claude.ai between your read and your update, so build each request from a fresh read. Sending an empty list clears every plugin from the Bundle.